Support staff at an airline want their rebooking agents back online after a downgrade, and the on-call engineer is tempted to re-allow the reservation tool's hostname right away. It was taken out of the settings for the rollback.

The airline runs self-hosted Claude Managed Agents with workload authorization grants (beta), where `wag` credentials let the server get an OAuth access token per agent. On a target release that has grants, the hosts come back last:

1. Set `agent_identity.wag`.
2. Replace each missing or changed `wag` credential.
3. If a backup was restored, repeat deletions made after it and stop again any access that had been stopped.
4. Return the `wag` credential and authorization server hosts to the `mcp` lists, `CMA_MCP__ALLOWED_HOSTNAMES` and any other setting they were removed from.

A session whose `wag` credential was removed calls the MCP server with another credential or none.